**A weaker model cannot guide a stronger one**

Pairing a strong generating model with a less capable consultant fails on the Claude API: the request comes back as `400 invalid_request_error`. The rule belongs to the beta advisor tool (`advisor_20260301`), where each executor model has a fixed set of permitted advisors. For example, `claude-sonnet-4-6` may be advised by `claude-opus-4-8`, but the reverse arrangement is rejected. To see which role a model plays, check where it is named. A model set at the top level of the request is the executor, and a model set within the advisor tool's definition is the advisor.